User profiles in the Claude API, managed at `/v1/user_profiles`, contain metadata about your end customers and no prompts or outputs. Profile data is retained according to standard policy until you delete the profile, and the feature is not eligible for zero data retention (ZDR). HIPAA-enabled organizations are allowed to use it, but the user profiles API is not a HIPAA-eligible service, so protected health information (PHI) must not appear in the profile data you send.